Omar maintains an internal email assistant for a hardware retailer. When sending fails halfway through an escalation, his code throws, and he is left with no logged reason and no explanation to hand back.

The email-agent demo in `anthropics/claude-agent-sdk-demos` has a pattern for this. An action there is a one-click chat operation whose TypeScript handler returns an `ActionResult`. The `forward_bugs_to_engineering` example in the Actions Specification (v2) wraps its work (fetching, AI analysis, sending, labeling and notifying) in try/catch and returns a failure instead of throwing:

```typescript
} catch (error) {
  context.log(`Failed to forward bug report: ${error}`, "error");
  return {
    success: false,
    message: `Failed to forward bug report: ${error.message}`
  };
}
```

The second argument, `"error"`, marks the `context.log` entry as an error. The returned `message` includes `error.message`, so Omar gets the cause both in the log and in the result.